**Should I boot a server against my test-restored backup?**

*To be thorough, I'd like to point a spare self-hosted Claude Managed Agents server at the second database where I loaded a test backup, just to click around. It's only a copy, so it seems harmless.*

Don't start a server on it, because the effects reach beyond the copy. The server would rerun the unfinished turns in the backup and make calls to your inference provider and your MCP servers. If you use the Files API, it could also delete your stored files.

A server isn't part of the test anyway. A backup passes when it loads into the second database (`<database>_restored`) without an error. Once you have that result, delete the second database; your live deployment keeps running throughout.